**Decision guide: internal help contact, support contacts, or neither**

Administrators of Claude organizations meet two features with similar names. The choice depends on who needs to reach whom.

**Members need someone inside the company to ask about access, seats, or features the organization manages.** Set an internal help contact. This is a person or team within your organization, available on Team and Enterprise plans and configured by a Primary Owner or Owner. Members see it in Settings > Account.

**You need to decide who can reach Anthropic's human support team.** That is the job of support contacts, which apply on Enterprise plans. They are separate from the internal help contact.

**You want someone to have a different role or more permissions, or you want a different Primary Owner.** The internal help contact won't accomplish that. Naming a contact leaves the Primary Owner in place and alters no one's role or permissions.

**The Primary Owner is the right person for members' questions.** No contact is needed, because members see the Primary Owner's name and email when none is set. If one was set earlier, a Primary Owner or Owner can click "Remove contact" in the Internal help contact section, and the Primary Owner's name and email return for members.